**Which call do I make to get the QoS summary for the people in a Zoom meeting?**

Send a GET request to the meeting participants path of the Zoom QSS API, with the meeting's identifier in place of `{meetingId}`:

```
GET /metrics/meetings/{meetingId}/participants/qos_summary
```

The QSS reference in the Zoom plugin for Claude (GitHub repository anthropics/knowledge-work-plugins) summarizes this operation as "List meeting participants QoS Summary". It appears under the Dashboards tag, and its operation ID is `dashboardMeetingParticipantsQOSSummary`. The base URL for the path is `https://api.zoom.us/v2`. Zoom defines scope names per operation, so the reference advises checking the Zoom API Hub operation page for the exact scopes before you implement the call.